**Q: I'm running an eval hill-climb on a Claude app for a client who approved a spending ceiling. After adding reps, the total no longer fits. Could I drop a few cases per round and not bother them?**

Don't do it quietly. By default, a hill-climb loop runs the same set of cases every round and never silently subsets it to fit a budget. The round count, reps and case count in the estimate your client approved must be what actually runs. When extra reps or the data split push the total above the approved ceiling, raise it before proceeding. Your client can then decide whether to lift the ceiling or cut costs openly, for example with fewer rounds or a cheaper judge model.